**Q: Am I right that the Tavily connector for Claude comes with some protection against prompt injection?**

That matches what Tavily's Claude marketplace listing says. It states that you can "ship with security built in with PII redaction and prompt injection protection." PII stands for personally identifiable information, and redaction means removing or masking it. Prompt injection refers to text, such as content on a web page, written to hijack a model's instructions. Both features are claims made in the listing, which names them without explaining how they work or how far the protection extends.